**Q: I got an error sending a reply from the peek panel in Claude Code's agent view. Is my message gone, or will it show up eventually?**

Read the error message, because it says whether the reply was saved. In agent view (`claude agents`, research preview), the peek panel is the view you open with `Space` to reply to a background session. When a reply can't be delivered but was saved, Claude Code sends it as the session's next prompt the next time you restart that session.

Replies prefixed with `!` (a Bash command) or `/` are never saved, so something like `!git status` or `/usage` has to be sent again. The same goes for any other reply that the error reports as unsaved.